**Reading a pause response field by field (self-hosted Claude Managed Agents)**

After `POST $ANTHROPIC_BASE_URL/v1/agents/{agent_id}/pause`, a request sent with the beta header `anthropic-beta: managed-agents-2026-04-01`, a self-hosted Claude Managed Agents server returns the agent object. A shortened version looks like this:

```json
{
  "id": "agent_local_011CYm1BLqPXpQRk5khsSXrs",
  "type": "agent",
  "status": {
    "type": "pausing",
    "paused_reason": {
      "type": "manual",
      "paused_by": { "type": "api_actor", "api_key_id": "server" },
      "paused_at": "2026-11-30T19:47:31.371070Z"
    }
  }
}
```

**`status.type`** says `pausing`, so the pause is under way and not complete. To watch it finish, rerun this Python SDK call until the value changes to `paused`, normally within 30 seconds:

```python
client = Anthropic()

agent = client.beta.agents.retrieve("agent_local_011CYm1BLqPXpQRk5khsSXrs")
print(agent.to_dict().get("status"))
```

Meanwhile the server's console may label the agent **Pausing…** or **Paused** and still show its sessions as **Idle**.

**`paused_reason.type`** is `manual` in the response to this request.

**`paused_reason.paused_by`** identifies the actor. The value above, an `api_actor` whose `api_key_id` is `server`, means that the request carried the server API key. That detail decides who can undo the pause. The server API key counts as an administrator, and under the built-in roles a pause set by an administrator can be lifted only by an administrator. An agent's creator who isn't an administrator therefore can't lift this one.

**`paused_reason.paused_at`** is the timestamp of the pause.

No field in this object describes the containers or pods that host the sandboxes. Even the final `paused` value is limited to what the server has on record about the agent's own sessions, and some work can carry on. Inspect the running containers or pods directly before treating the agent's activity as over.